**Two `name` fields: which one is the title?**

*There's a `name` on the Artifact and another inside each version. Sometimes they disagree. Which do I display?*

For the current title, use the Artifact-level `name` from the Claude Compliance API's `GET /v1/compliance/apps/code/artifacts`. It is null if no title is recorded, it can be a default title if nobody named the Artifact, and it holds the title even when `versions` is empty, as for a Claude Doc or Claude Sheet. It never falls back to a version identifier.

`versions[].name` is the title at that particular version, and it does fall back to the version identifier when an older version's title is no longer retained. Mismatches are normal: the current title can differ from the published version's title, and a Doc's title can differ from the first heading in its export.